Residents ask a local-news site what the town council has said about a proposed skate park. The developer feeds months of meeting minutes to Claude Opus 5.6 over the Claude API, and nearly all of that text concerns parking, budgets and drains.

Grounding the response in quotes suits a long document task like this. The prompt asks Claude to quote the relevant passages first and only then carry out the task. For current Claude models, including Claude 4.6 and later models and Claude Haiku 4.5, this helps Claude focus on the relevant content and ignore the rest. One pattern uses two output tags, requested after the documents:

```text
Find quotes from the minutes that are relevant to the skate park proposal. Place these in <quotes> tags. Then, based on these quotes, summarize the council's discussion. Place your summary in <info> tags.
```